A cost accountant at a plant on Infor M3 wonders why the setup lists standard cost as a gap and why routing times carry no money yet. According to the ERP-scope reference in Claude for Manufacturing, standard cost is not available from M3 to the plugin. Onboarding therefore records the read order as last purchase price from purchase order lines, then a supplied cost, and places standard cost on the gaps list. The reference also says M3's item record has no revision field, so the revision is either the item-ID suffix or on the drawing. Onboarding asks which time unit the work centers use for setup and run time; operation times stay uncosted until that unit is recorded, as in the plugin's example:

```markdown
- **Operation time unit:** minutes - confirmed 2026-11-06
```